**The Claude Tag Slack workspaces data source in Terraform**

The Anthropic Terraform provider manages an Anthropic organization and its Claude Managed Agents resources as code. It is in public beta, so breaking changes that require configuration updates may occur. Its only official address is `anthropics/anthropic`, and `terraform init` installs it from the Terraform Registry for any configuration that uses `source = "anthropics/anthropic"`.

Among its data sources is `anthropic_beta_claude_tag_slack_workspaces`, which reports the Slack workspaces that are set up in Claude Tag. The result is a read-only list named `items`. All four arguments (`betas`, `include_inherited`, `max_items` and `slack_workspace_id`) are optional, so an empty block is enough:

```hcl
data "anthropic_beta_claude_tag_slack_workspaces" "all" {}
```

This block fetches every workspace, because `max_items` is unset. That argument is a number giving the maximum count of items to fetch, and both leaving it out and setting it to 0 mean that all items are fetched.

The block also needs no beta configuration of its own to send the Claude Tag beta value. The data source always puts `experimental-claude-tag-2026-10-21` in the `anthropic-beta` header. Its `betas` argument, a list of strings, supplies further values, which are sent in addition to that fixed one and to whatever `betas` the provider itself carries.

Every entry in `items` describes one workspace through six read-only attributes:

- `id`, the workspace's identifier
- `created_at`, the time it was set up
- `updated_at`, the time Claude Tag's record of it last changed
- `settings`, the values it stores or, with `include_inherited`, the values that apply in it
- `slack`, Slack's own identifier for the workspace
- `sources`, which gives, for each setting, the settings level that its value in `settings` comes from